AI for Science is Anthropic's grant program for ambitious research projects that need more capacity than a seat on the Claude Team plan for scientists provides. The program is application-based, and applications are reviewed on merit. Details about the program and how to apply are in the announcement "Introducing Anthropic's AI for Science Program" at anthropic.com/news/ai-for-science-program.